For debugging, the builder of a chess-coaching app wants to see why Claude Fable 5.1 recommends a given opening drill, and also what it is doing as it searches game archives. Her workaround is a tool description that tells the model to spell out its full reasoning in the reply.

That workaround carries a risk. Prompts, skills and tool descriptions asking Claude Fable 5.1 to write out its thinking might be declined under the `reasoning_extraction` category. The Claude API offers a supported route: set `thinking.display` to `"summarized"`. The response's `thinking` blocks then hold summarized reasoning, along with progress updates, which are the short notes the model writes between tool calls. She can remove the instruction from the tool description and read both kinds of information from those blocks.